End dates, automatic endings and custom conversation retention periods do not delete a Security posture attestation in claude.ai. An attestation records how an organization stands on a security control, and it consists of fields and a comment (the saved written answer). Anthropic keeps both parts when the attestation reaches its end date, keeps both when it ends automatically, and keeps both when the organization's custom conversation retention period passes.